**Design note: who obtains each token in a Python AKS service that calls Claude**

Our Python service runs on Azure Kubernetes Service (AKS) with Entra Workload Identity and authenticates to the Claude API through Workload Identity Federation. Authentication takes two hops. The Kubernetes-projected token, found in the file named by `AZURE_FEDERATED_TOKEN_FILE`, is sent to Microsoft Entra's token endpoint as a federated `client_credentials` assertion. The Entra access token that comes back is then traded at `POST /v1/oauth/token` for an Anthropic access token.

**Hop one has two options.** We could write the request to Entra ourselves. Because the service already uses the Azure Identity client library, we take the token from `DefaultAzureCredential` instead, with the scope `api://<APP_ID>/.default`, where `<APP_ID>` is the client ID of the app registration for the Claude API audience. The library picks up `AZURE_FEDERATED_TOKEN_FILE`, `AZURE_CLIENT_ID` and `AZURE_TENANT_ID` and does the Entra exchange.

**Hop two belongs to the Anthropic Python SDK.** We wrap hop one in a function that returns the Entra access token string and pass it to this builder as `provider`:

```python
import os

import anthropic
from anthropic import WorkloadIdentityCredentials


def build_client(provider):
    return anthropic.Anthropic(
        credentials=WorkloadIdentityCredentials(
            identity_token_provider=provider,
            federation_rule_id=os.environ["ANTHROPIC_FEDERATION_RULE_ID"],
            organization_id=os.environ["ANTHROPIC_ORGANIZATION_ID"],
            service_account_id=os.environ["ANTHROPIC_SERVICE_ACCOUNT_ID"],
            workspace_id=os.environ.get("ANTHROPIC_WORKSPACE_ID"),
        ),
    )


def greet(client):
    return client.messages.create(
        model="claude-opus-5-6",
        max_tokens=1024,
        messages=[{"role": "user", "content": "Hello from Azure"}],
    )
```

`federation_rule_id` names the federation rule that the Entra token must satisfy. Our rule matches the managed identity's object ID in `oid` and the tenant ID in `tid`. Since our tokens are v2.0, its `audience` is the `<APP_ID>` GUID, taken verbatim from a decoded token's `aud` claim.